An events organizer has asked a contractor for the simplest possible helper: it joins a webinar rehearsal, posts one greeting in the text panel, and never reads replies. The contractor dreads writing a whole callback class for a single outgoing line.

He can skip it. According to the Zoom plugin's Windows Meeting SDK guide, part of a partner-built plugin in Anthropic's knowledge-work-plugins repository, event listeners are optional for some features. A listener is the class, registered with `SetEvent()`, that the SDK calls when events occur. An app that only sends chat messages and does not receive them has no need for `SetEvent()` on `IMeetingChatController`:

```cpp
IMeetingChatController* chatCtrl = meetingService->GetMeetingChatController();
// Don't need SetEvent() if you only send messages, don't receive
chatCtrl->SendChatTo(L"everyone", L"Hello");
```

The exemption holds for send-only use. If the organizer later wants the helper to receive messages, that condition no longer applies.